**Backend or app: how responsibilities divide in a Zoom Video SDK iOS project**

The Zoom plugin, a partner-built Claude plugin in Anthropic's knowledge-work-plugins GitHub repository, has a skill for building custom iOS video experiences on the Zoom Video SDK with either UIKit or SwiftUI. Its guidance splits the work between a backend service and the iOS app.

| | Backend | iOS app |
|---|---|---|
| Prerequisite | A service for token generation | A project with Video SDK binary integration, and permissions handling for camera and mic |
| Credentials | Holds the SDK key and secret | Uses a short-lived token |
| Steps in the primary path | Step 1 | Steps 2 to 5 |

The backend's part of the skill's five-step primary implementation path comes first: it generates a short-lived Video SDK token. The skill states that the SDK key and secret stay on the backend only, so they do not belong in the app.

Everything after token generation falls to the app. It initializes the Video SDK and registers delegates, the objects through which SDK events arrive. Next it joins the session, supplying a user identity together with the token. While in the session it translates participant and media delegate events into UI state. At the end it deals with a leave or a disconnect by cleaning up explicitly.

The token is the point where the two sides meet. The backend produces it in step 1 and the app presents it in step 3, which is why a backend service for token generation appears among the skill's three prerequisites.